For an IP tool to follow one practice's enforcement posture, portfolio and approval matrix rather than generic ones, those details need a home that each skill consults before acting. In Anthropic's claude-for-legal IP Counsel Plugin, that home is a plain-English document produced by the cold-start interview, the setup conversation held on first use. A user who wants to adjust the profile edits its prose directly, with no config file involved. The document is stored at:

```
~/.claude/plugins/config/claude-for-legal/ip-legal/CLAUDE.md
```